A developer building an LLM gateway for podcast apps wants to register each app as a separate customer with Anthropic. It feels like account administration, so she loads the organization's `sk-ant-admin...` key into the registration service.

That is the wrong credential. User profiles, which attribute requests to end customers, are a separate API from the Admin API. On the Claude API, the `/v1/user_profiles` endpoints do not take an Admin API key. They accept either of these:

- a Developer API key
- a token with the `workspace:developer` scope

The credential has to come from a person or service account with the developer role or higher. Her registration service should be configured with one of these before it calls `POST /v1/user_profiles`.